**"This account is not approved by your enterprise admin"**

A person who signs in to Claude Desktop on a managed computer and lands on a page reading "This account is not approved by your enterprise admin" has used an account outside the approved organization, and logging out is the only action available. Members of the approved organization have a different experience: once signed in, they are switched to it. The approved organization is identified by its ID, copied by an Owner from claude.ai/admin-settings/organization and deployed in the Claude Desktop policy key `forceLoginOrgUUID`.